Sessions that hit a limit on tool use or a limit on compaction got dedicated error types in Anthropic's Python SDK on 2026-11-02. Code that inspects session errors finds them in version 2.4.0 under the exact names `tool_use_limit_reached_error`, for the tool use limit, and `compaction_limit_reached_error`, for the compaction limit.